**A pairing session on parallel tool calls with the Claude API**

*Mira maintains a travel planner built on Claude API tool use. Tomas is helping her debug it.*

**Mira:** Flight, hotel and weather lookups are independent, yet Claude requests them one after another.

**Tomas:** How does your history record the results?

**Mira:** Each `tool_result` block, the answer to a call, goes in its own turn.

**Tomas:** That formatting is the likely cause. Gather all the `tool_result` blocks into one user message.

**Mira:** I tried batching once and got `tool_use ids were found without tool_result blocks immediately after`.

**Tomas:** Two things produce that. Either some `tool_use` ID had no matching result, or the message started with something other than a `tool_result`. Did you lead with text?

**Mira:** A line saying "Here are the results."

**Tomas:** Results go before any text, and every `tool_use` block in the assistant response needs its own.

**Mira:** For bookings I want the opposite behavior. I set `disable_parallel_tool_use` when returning results, and it seemed to be ignored.

**Tomas:** By then the calls already exist. It belongs on the request that returns `tool_use`, because a later request can't affect earlier tool calls.

**Mira:** Last one. A response stopped with `pause_turn`, I replied "continue", and the API said `was found without a corresponding ... block`.

**Tomas:** A server tool was still waiting to run. Does the message end by saying that a tool wasn't provided or isn't available?

**Mira:** No.

**Tomas:** Then your added user message is the problem. Remove it, and let the request end with the paused response as an `assistant` message.